**`resumption_token_check_unavailable` and other retryable failures**

`resumption_token_check_unavailable` is a code on a 529 error in Resumable Messages, a Claude Platform beta. The fix is to resend the resuming request with the same resumption token. That fix also covers a 429, any other 5xx, a stream `error` event and a response that never arrives. Each retry that the API serves is billed, generates new output and can run server tools again. After a failed stream, remove that stream's new output from your display.